# Self-test: listing and retrieving Compliance API sessions

All four exercises assume a Claude Enterprise organization with the Compliance API enabled and a Compliance Access Key scoped `read:compliance_user_data`. Local sessions run on users' machines. Remote sessions run in the cloud in Anthropic-managed environments, and they also include Claude Tag sessions on a self-hosted runner pool and sessions in the new projects experience.

**Exercise 1.** A script lists all sessions across the organization. What must it look up first?

*Answer.* It looks up nothing, because organization-wide listing has no prerequisite.

**Exercise 2.** The script should now show sessions for three particular users. What is possible in each family?

*Answer.* The list at `/v1/compliance/apps/sessions/remote` can be filtered to those users with IDs obtained from the List organization users endpoint. The list at `/v1/compliance/apps/sessions/local` has no user filter.

**Exercise 3.** HIPAA readiness is enabled. One user, signed in with a Claude Enterprise account, runs Cowork in Claude Desktop, Claude Code in a terminal, and the Claude add-in for Excel. Which sessions do the local endpoints return, and how long is the content kept?

*Answer.* The Cowork and Claude Code sessions are returned and the Excel session is not, since HIPAA readiness limits local results to those two products. Captured session content is stored for 30 days.

**Exercise 4.** Zero data retention (ZDR) is in effect for a local session. What do the list, retrieve, and messages endpoints do with it?

*Answer.* List results exclude the session. The retrieve endpoint and the messages endpoint each respond with 404.